An Enterprise user who wants to hand Claude a task from a browser or a phone needs an owner to enable Claude Cowork for web and Claude Mobile first. Team members get those two surfaces in beta, and Pro, Max, and Ultra subscribers have them as well. Every paid plan (Pro, Max, Ultra, Team, Enterprise) can use Cowork through Claude Desktop for macOS, Windows, and Linux (beta). The fourth surface is the Claude in Chrome side panel. Cowork is limited to paid plans on all four.